**Handling `interactive_message_actions` for Zoom chatbot buttons**

A Zoom Team Chat bot that is meant to react to button presses needs an `interactive_message_actions` case in its webhook handler. Three other conditions sit beside it: signature verification on the webhook has to pass, the server has to answer with a 200 status, and the Bot Endpoint URL has to be set correctly. Together these four points form the checklist that the Zoom plugin's Team Chat troubleshooting guide (anthropics/knowledge-work-plugins) offers under "Button clicks not triggering webhooks".